A streamed Claude API response reports progress at two levels, the whole message and each content block (a piece of the message such as text or a tool_use), with three event types per level. The message is opened by `message_start`, updated by `message_delta` and closed by `message_stop`. A block is opened by `content_block_start`, filled in by `content_block_delta` and closed by `content_block_stop`, for six types in total. In the Python SDK, the name is read from `event.type`:

```python
for event in client.messages.create(
    model="claude-opus-5-6",
    max_tokens=64000,
    messages=[{"role": "user", "content": "Write a story"}],
    stream=True,
):
    print(event.type)
```